The first human turn carries most of the weight in a Claude Opus 4.8 coding product that limits how often users interact. It should state three things clearly and accurately: the task, the intent behind it, and the relevant constraints. A description specified this well at the start can help maximize the model's autonomy and intelligence while minimizing the extra tokens spent after user turns. The pattern suits Claude Opus 4.8 in particular, because it is more autonomous than prior models.